**Worked example: repairing an executive update**

This hypothetical draft is revised with the rules of the stakeholder-update skill, part of Anthropic's product-management plugin.

*First draft:* "Status: Green. The team held planning sessions and closed many tickets this week. The launch date is also at risk because a scope decision is still open. We need help."

**Fix the order.** The skill calls burying the lead the most common mistake in stakeholder updates. The launch risk is the most important thing here and it is bad news, so it moves to the top, ahead of the good news.

**Fix the color.** Updates carry a Green/Yellow/Red status, meaning on track, at risk and off track. The skill says these colors should reflect reality, not optimism, and that Yellow is good risk communication, not a failure. This project is Yellow.

**Fix the ask.** Asks should be specific and actionable. By the skill's test, "We need help" is not an ask, while "We need a decision on X by Friday" is.

**Fix the framing.** For executives, everything is put in terms of outcomes and goals, so the activities (sessions held, tickets closed) come out. The skill also tells Claude to use bold for key points and bullets for lists, and to keep an executive update under 300 words.

*Revised draft:*
- **Status: Yellow.** The launch date is at risk because the scope decision is open.
- **Ask:** We need a decision on scope by Friday.
- **Progress:** The other work toward the launch goal is on plan.

An engineering version could be longer, provided it remained structured for skimming.